`running` is the one session status that Claude Managed Agents meters for runtime. While a session holds that status, time accrues at $0.08 USD per session-hour, measured to the millisecond. The statuses `idle`, `rescheduling` and `terminated` do not count toward runtime. Tokens are the other billing dimension and are charged separately at the model's rates. The $0.08 rate is Anthropic's and does not apply on Amazon Bedrock, where AWS bills Claude Managed Agents usage.